Ninety days is how long the server certificate lasts in a Docker Compose MCP tunnel built with Anthropic's mcp-tunnels plugin. No proxy restart is involved in renewal, because the proxy polls the file and reloads it, and the certificate authority registered in the Claude Console stays as it is. The procedure given by `/create-docker-mcp-tunnel` is to sign again with that same authority and put the result in place of `data/tls.crt`.